**50 sessions in the resume picker and a tidier home directory**

Fifty is the initial number of sessions in Claude Code's resume picker from version 2.1.47 onward, up from 10, a change made so that sessions are found faster. A second housekeeping change in that release targeted home directory clutter: config backup files no longer go in the home directory root and are stored in `~/.claude/backups/` instead.